**Our developers often step away between messages, come back, and get a slow first reply in Claude Code. I don't want caching switched off. I'd just like to decide centrally how long it sticks around. Is there a knob for that?**

Yes: `CLAUDE_CODE_PROMPT_CACHE_TTL`. Add it to the `env` block of Claude Code's managed settings to control, for your organization, how long the main conversation's prompt cache lasts. TTL here means the cache's lifetime, which is five minutes or one hour. After the cache expires, the next response can be slower and more expensive while it rebuilds, and that may be what your developers are seeing.

The variable concerns the main conversation. Subagents, which start separate conversations of their own, fall outside the main-conversation TTL bucket and get five minutes, even on a subscription, until you choose a longer lifetime.